**Q: We built our own homegrown scheme for keeping our huge MCP server's tool list manageable. Does the Progressive Disclosure Working Group want anything from teams like us?**

It does. One of the stated goals of the MCP Progressive Disclosure Working Group, which it labels "evangelizing standards," is to invite feedback from developers and maintainers of large Model Context Protocol servers and clients. The purpose is to move such projects away from bespoke implementations, like your homegrown scheme, and toward standardized extensions. This matters because similar features built separately on different servers are harder for clients to use effectively. It is an invitation only: the group can document patterns, but it cannot require your server to behave in a particular way.